Three things get answered for a prospective client in one brief document from Anthropic's Claude for Financial Advisors plugin: which materials were reviewed, what the next step is, and who will be in touch at what point. Each has its own numbered heading, beginning with "What We Received," continuing with "What Happens Next," and ending with "Who You'll Hear From, and When." The document built on these three parts is the "What to Expect" template of the plugin's prospect-intake skill.